When a Claude Code plugin acts differently from what your settings seem to say, find how far it progressed before changing anything. Ask three questions in order. Is it declared in settings? Has Claude Code fetched its files into `~/.claude/plugins/`? Did the current session load it? These questions match the three stages, declared, fetched and loaded, that an `enabledPlugins` entry passes through before it becomes a plugin you can use.